**Code review: an upload helper for the Claude Files API**

The pull request adds this helper, written for the Anthropic Python SDK 0.124.0 or later:

```python
import anthropic
from pathlib import Path

client = anthropic.Anthropic()

def upload_report():
    # 30-minute expiry guarantees deletion; extend later if needed
    f = client.files.upload(
        file=Path("report.pdf"),
        expires_in_seconds=1800,
    )
    return f.id
```

**Passing a `Path` is fine.** `client.files.upload` accepts any `PathLike` and reads it for you, safely even under `AsyncAnthropic`. The alternatives are an open binary file object or a `(filename, content, content_type)` tuple.

**The value 1800 is out of range.** `expires_in_seconds` must be a whole number from 3,600 through 7,776,000, which is 1 hour to 90 days counted from upload.

**The comment makes two wrong claims.** An expiry can't be changed once the file is uploaded, so "extend later" is impossible. Expiry also isn't a guaranteed-deletion control, so the comment shouldn't promise deletion.

**Log more of the result.** The returned object has `id`, `size_bytes` and `expires_at`. Using `client.files` with no beta header is the right approach here: `expires_at` is then `None` for files with no expiry, whereas requests carrying `files-api-2025-04-14` get the field only when it's set.

Suggested revision, with a one-day lifetime:

```python
def upload_report():
    temporary = client.files.upload(
        file=Path("report.pdf"),
        expires_in_seconds=86400,
    )
    print(f"File ID: {temporary.id}")
    print(f"Size: {temporary.size_bytes} bytes")
    print(f"Expires at: {temporary.expires_at}")
    return temporary.id
```